**What a Chat or Cowork choice in the message box means for testing**

If the message box in Claude on the web asks you to pick between **Chat** and **Cowork**, your account lacks the experience that merges the two. That matters when you test a website embedded in an MCP App through a custom connector, because the test conversation runs in that merged mode, called the unified Claude experience. Members of Team and Enterprise plans can turn to an Owner or Primary Owner, who manages it under **Organization settings > Capabilities** with the setting named **Chat and Cowork unified**.